**Q: Am I right that, in the sample records language of the clinical-trial-protocol skill's template, it's the sponsor who tells the investigator when documents can finally go?**

Yes. The records-retention example text in `FDA-Clinical-Protocol-Template.md`, from the clinical-trial-protocol skill in Anthropic's anthropics/healthcare repository, reads: "It is the responsibility of the sponsor to inform the investigator when these documents no longer need to be retained." The sentence just before it adds a safeguard: "No records will be destroyed without the written consent of the sponsor, if applicable." So the sponsor both gives notice and, where applicable, provides consent in writing. Like all example text in the template, this passage can be used as written, tailored to the trial, or deleted if it does not fit.